Anthropic's `ant` CLI, the command-line client for the Claude API, writes the method, URL and status of a failed request to stderr. Where the error message goes depends on the version. From `ant` 2.17.0 onward it is written to stderr as well, while releases before 2.17.0 sent the message to stdout.